**Q: To log or report progress from a FastMCP tool, I have to build a context object and pass it in myself, right?**

No. According to Anthropic's mcp-builder Python guide (anthropics/skills repository), FastMCP, the MCP Python SDK's high-level server framework, can inject a `Context` parameter into tools automatically. You import `Context` alongside `FastMCP` and add a `ctx: Context` parameter to the tool's function signature:

```python
from mcp.server.fastmcp import FastMCP, Context

mcp = FastMCP("example_mcp")

@mcp.tool()
async def advanced_search(query: str, ctx: Context) -> str:
    '''Advanced tool with context access for logging and progress.'''
```

The guide names four kinds of advanced capability that the injected object provides: logging, progress reporting, resource reading and user interaction. Inside the function, you reach them through `ctx`.